**Q: Building an MCP client with OAuth. Is Dynamic Client Registration the way to register it, or is there something newer?**

Prefer Client ID Metadata Documents. Revision 2026-07-28 of the Model Context Protocol (MCP) specification deprecated the OAuth 2.0 Dynamic Client Registration Protocol as a client registration mechanism in their favor. In MCP, a Deprecated feature is still in the specification but is scheduled for removal. There is one exception to keep in mind: Dynamic Client Registration remains available for backwards compatibility, for the case where an authorization server does not support Client ID Metadata Documents. When the authorization server does support them, they are the mechanism to choose.